**There's one nightly report request to Claude that I want to be extra persistent. Do I need a second client object just for it?**

A second client isn't needed. In the Anthropic PHP SDK, a call takes a `requestOptions:` named argument, and `maxRetries` inside it sets the retry count for that call alone:

```php
use Anthropic\Messages\Model;
use Anthropic\RequestOptions;

$result = $client->messages->create(
    maxTokens: 1024,
    messages: [['role' => 'user', 'content' => 'Hello, Claude']],
    model: Model::CLAUDE_OPUS_5_6,
    requestOptions: RequestOptions::with(maxRetries: 5),
);
```

This request may be retried up to five times. Your other calls keep the client's default, which is two retries unless you configured a different number when creating the client. Both `use` lines are there for the short names `Model` and `RequestOptions`.